The Claude Messages API endpoint, `https://api.anthropic.com/v1/messages`, can be called from `curl` with `ant` CLI credentials from `ant auth login`. This request sends the user message "hi" to `claude-opus-5-6` with `max_tokens` set to 256. It has three headers: the bearer token, the `anthropic-version` value `2026-10-21`, and the JSON content type.

```bash
curl https://api.anthropic.com/v1/messages \
  -H "Authorization: Bearer $(ant auth print-credentials --access-token)" \
  -H "anthropic-version: 2026-10-21" \
  -H "content-type: application/json" \
  -d '{
    "model": "claude-opus-5-6",
    "max_tokens": 256,
    "messages": [{"role": "user", "content": "hi"}]
  }'
```